**The on-device policy status check in Claude Desktop**

The on-device policy status check is how Claude Desktop learns whether Claude Code managed settings have replaced an organization's Claude Desktop policy on a computer. It runs each time Claude Desktop starts Claude Code on the device for a session in the Claude tab or the Code tab. At that point Claude Desktop asks Claude Code whether it applies the managed policy values that Claude Desktop sent to it. The check requires Claude Desktop 5.1231.0 or later. Sessions over SSH and Code sessions in WSL are checked separately.